A morning standup update can be assembled in two ways, depending on whether the engineer's tools are connected. When they are, recent commits, pull request activity and ticket updates are pulled in. When they are not, the engineer describes the work and gets it back formatted. Commits, PRs, tickets and chat are the kinds of activity the update draws on. Anthropic's knowledge-work engineering plugin offers this workflow as the `/standup` command.